Questions about code quality, about which refactoring should come first, or about a maintenance backlog are meant to activate a particular skill in Anthropic's Engineering plugin. So are the exact phrases "what should we refactor", "code health", "technical debt audit" and "tech debt". The skill that responds to all of these is `tech-debt`, defined in `engineering/skills/tech-debt/SKILL.md` in the GitHub repository anthropics/knowledge-work-plugins, and it identifies, categorizes and prioritizes technical debt.